A build fails on a pull request for a payment-reconciliation service written in Go. The author wanted to hand mismatched ledger entries to an agent and typed the path to it entirely in lowercase, remembering a TypeScript project.

In the Anthropic Go SDK, the path to Claude Managed Agents is capitalized at both steps after the client:

```go
client.Beta.Agents
```

Managed Agents is the Claude Platform feature organized around agents, sessions and environments, and the Go SDK's support for it is beta, which the `Beta` segment reflects. When the service goes on to handle the events that a session streams, the Go event types carry the `BetaManagedAgents*` prefix. The types and method signatures are in the `anthropic-sdk-go` repository at `https://github.com/anthropics/anthropic-sdk-go`.